**Pulling cut lists out of a cabinetmaker's session**

A woodworking shop's planning tool has the agent paste cut lists into its replies, and the developer copies them into files by hand. On a self-hosted Claude Managed Agents server, the preview Files API lets clients download what an agent writes under `/mnt/session/outputs`, once a file store is set and copying is on.

After waiting for `session.files_synced` and checking `session.error` events, this Python SDK code saves each output:

```python
client = Anthropic()
session_id = os.environ["SESSION_ID"]
betas = ["managed-agents-2026-04-01", "self-hosted-files-2026-12-09"]

for file in client.beta.files.list(scope_id=session_id, betas=betas):
    if file.downloadable:
        with client.beta.files.with_streaming_response.download(
            file.id, betas=betas
        ) as content:
            content.stream_to_file(file.id)
        print(f"Saved {file.filename} as {file.id}")
```

The client must point at the self-hosted server, and both calls carry `betas`. The `downloadable` check skips the shop's own uploads, which can't be downloaded. Files are saved under their IDs because names can repeat.